How many customers does a broken bucket or key affect? Take a business that serves ten customers with Claude, nine on the business's own bucket and key and one on a bucket and key the customer holds. If the business's key or bucket fails, all nine feel it. If the tenth customer's key or bucket fails, usually only that customer is affected. Enterprise Frontier Safeguards (EFS) scopes failures this way, according to whose key or bucket the traffic uses.